# Email Reply: Extending the Session Export and the Group Sync

**Subject: Re: updates to our Claude Enterprise scripts**

Hi Tomas,

You asked what the August 2026 releases changed for the two scripts you inherited.

**Session export (Compliance API).** On August 26, the session endpoints came out of beta for Cowork and Claude Code sessions. The local session endpoints, which return sessions run on users' machines, also began returning two more kinds of transcript: Claude Science, and Claude for Microsoft 365 in Excel, PowerPoint, Word, and Outlook. Those two additions were in beta for Claude Enterprise organizations. No new credential was involved; the existing Compliance Access Key with the `read:compliance_user_data` scope reads them.

The script labels each row by `product_surface`. Claude Science is an exact value, while Microsoft 365 needs a prefix match:

```python
def label(product_surface):
    if product_surface == "claude_science":
        return "Claude Science"
    if product_surface.startswith("office_agents"):
        return "Claude for Microsoft 365"
    return product_surface
```

**Group sync (Admin API).** User management for Claude Enterprise (claude.ai) organizations, meaning members, invites, groups, and custom roles, left beta on August 19. Group and custom-role requests stopped needing `anthropic-beta: ce-user-management-2026-07-13`. Requests that still sent it were accepted unchanged, so remove it whenever convenient.

You also wondered about porting the sync to an SDK. The Admin API support added to the SDKs and `ant` CLI on August 26 covered organization info, members, invites, workspaces and their members, API keys, rate limits, service accounts, workload identity federation issuers and rules, and customer-managed encryption keys. The Claude Enterprise user-management and analytics endpoints stayed curl-only, as did usage and cost reports, so the sync keeps its curl calls.

Best,
Ana